**Q: I'd like Claude to work with a service we depend on, but I can't find an MCP Server for it anywhere. Am I stuck waiting for the vendor to publish one?**

You're not stuck. With Model Context Protocol (MCP), you can create your own MCP Server to wrap access to any service you need to integrate with. Service providers often release official implementations, but anyone may author one. Yours would do the same job as any other MCP Server: act as the interface to the outside service and hold the tools, each a schema and a function, that call it. Your application's server then connects to it as an MCP Client. In this case, the work of creating and maintaining those tool implementations is yours.